Deferred loading cannot be mixed across the enabled members of the browser toolset in a Claude Messages API request. If one enabled member of `browser_toolset_20260801` resolves to deferred, all the other enabled members need to resolve the same way. A member counts as enabled when it is offered to the model rather than withheld from the served schema. The setting that governs deferral is `defer_loading`, an optional boolean or null placed under a member's key in the toolset's `configs` object, for example at `configs.type.defer_loading`.